# Code review: one shared token in a multi-user Managed Agents app

**Change under review.** A Python service built on Claude Managed Agents is opening to outside users. It reads one token at startup and hard-codes it at session creation time for every session, whoever is logged in:

```python
GH_TOKEN = os.environ.get("GITHUB_TOKEN")
```

**Comment 1: this design fits only one tenant.** A single token fixed at session creation works for a one-tenant setup. It falls apart as soon as there are end users, because each of them needs their own GitHub credential, isolated from the others.

**Comment 2: move the tokens into vaults.** A vault is a per-user container of credentials. Register it once, then reference it by ID on every session created for that person. One user's GitHub, Linear or Slack tokens then stay separate from everyone else's. In the Python SDK (under `client.beta`), with `vault` being the logged-in user's vault and `agent` and `env` the existing agent and environment, session creation becomes:

```python
session = client.beta.sessions.create(
    environment_id=env.id,
    agent={"type": "agent", "id": agent.id, "version": agent.version},
    vault_ids=[vault.id],
    title="Operate demo",
)
```

**Comment 3: drop the planned secret store.** The pull request proposes building a token table as a follow-up. Vaults make that unnecessary: we run no secret store of our own and pass no tokens on each request. The audit trail is also tied to the vault, so we always know which end user an agent was acting for.

**Comment 4: OAuth services are covered.** Vault credentials accept either a static bearer token or a full OAuth flow with refresh, for services that require it. Both shapes go through the `auth=` parameter of `client.beta.vaults.credentials.create`.